**How do I see how much a Claude Code compaction shrank the conversation, and whether it failed?**

Look for the OpenTelemetry event `claude_code.compaction` (`event.name` is `"compaction"`), which Claude Code logs when conversation compaction completes. Compare `pre_tokens`, the token count before compaction, with `post_tokens`, the count afterward. Both figures are approximate.

For the outcome, read `success`, which is `"true"` or `"false"`. When compaction failed, `error` holds the error message. The `trigger` attribute separates `"auto"` compactions from `"manual"` ones, and `duration_ms` tells you how long the compaction took. Grouping by `trigger` lets you compare size reduction and duration between the two kinds.